Which ID goes first in a Python SDK call for Claude Tag Bundle credentials depends on the method. Creating or listing credentials puts the Bundle's ID in the positional slot. Reading one credential puts that credential's ID there and moves the Bundle to a keyword:

```python
creds = client.beta.organization.claude_tag.bundles.credentials

creds.list("capp_011CZkZjLP1cWxj5EtMmdgbq")
creds.retrieve(
    "apc_01SvpyRQK3nN6eH9uhRA7n1q",
    bundle_id="capp_011CZkZjLP1cWxj5EtMmdgbq",
)
```

The Bundle's ID begins with `capp_`. The credential's ID, found in `id` when the credential is created, begins with `apc_`. These calls belong to the beta Claude Tag API, for Claude Enterprise organizations only.